**Cost of a reply cut by `linked_organization_billing_unavailable`**

The Claude API error `linked_organization_billing_unavailable`, when it cuts a reply that Claude had started, leaves that reply unbilled. In Claude Platform OAuth linked billing (beta), where a customer's linked organization pays for an app's requests, neither the app developer nor the customer is charged for it. One exception applies. A step that the request had finished before the cut is paid for by the customer, and Claude's turn before a web search is an example of such a step.